The webhook event payload in Claude Managed Agents (beta) has one structure for all event types. At the top level sit `"type": "event"`, the event's `id`, and `created_at`, the time the event occurred. The nested `data` object holds the event `type`, the resource's `id`, the `organization_id`, and the `workspace_id`. This example reports an idled session:

```json
{
  "type": "event",
  "id": "whe_9d5c1f7e...",
  "created_at": "2026-03-18T14:05:22Z",
  "data": {
    "type": "session.status_idled",
    "id": "sesn_01XYZ...",
    "organization_id": "8a3d2f1e-...",
    "workspace_id": "c7b0e4d9-..."
  }
}
```